Mutiny is a software startup in North America whose product serves GTM (go-to-market) teams. It helps them create the customer-facing assets they need to generate pipeline and close deals, including personalized pitch decks, deal rooms and business cases, all generated in the customer's own brand. Sales reps describe what they need, and Mutiny's AI agents, built on the Claude Platform, produce the asset, so the rep does not have to wait on marketing or design.